# Code review: a Python settings module for Claude Opus 5.5

This module holds an application's own constants for Claude Opus 5.5. The names belong to the application and are not SDK fields.

```python
MODEL_IDS = {
    "claude_api": "claude-opus-5-5",
    "microsoft_foundry": "claude-opus-5-5",
    "claude_platform_on_aws": "anthropic.claude-opus-5-5",
    "amazon_bedrock": "anthropic.claude-opus-5-5",
    "bedrock_runtime": "anthropic.claude-opus-5-5",
}
THINKING_ENABLED = False
THINKING_BUDGET = 8000      # meant for budget_tokens
SYNC_OUTPUT_LIMIT = 300_000
```

**`claude_platform_on_aws` is wrong.** Claude Platform on AWS identifies the model as `claude-opus-5-5`, as the Claude API and Microsoft Foundry do. If Google Cloud entries are added later, both the Google managed and Anthropic managed versions of Claude Models on Google Cloud use that same string.

**`bedrock_runtime` lacks its prefix.** The `amazon_bedrock` entry is right, but Amazon Bedrock (bedrock-runtime) uses `global.anthropic.claude-opus-5-5`.

**Remove `THINKING_ENABLED`.** Claude Opus 5.5 cannot run with thinking disabled, because adaptive thinking is permanently on for it.

**Replace `THINKING_BUDGET`.** `budget_tokens` belongs to extended thinking, the manual mode of earlier Claude models. Under adaptive thinking the model chooses how much to think, and the effort parameter is the control. When effort is left unset on the Claude API, Claude Opus 5.5 uses `medium`.

**Split the output limit.** The 300k figure is valid only on the Message Batches API, in beta, with the `output-300k-2026-03-24` header. Synchronous Messages API calls stop at 128K. The header is also supported by Claude Opus 5, 4.8, 4.7 and 4.6, Claude Sonnet 5.5, 5 and 4.6, and Claude Haiku 5.5.

```python
MODEL_IDS = {
    "claude_api": "claude-opus-5-5",
    "microsoft_foundry": "claude-opus-5-5",
    "claude_platform_on_aws": "claude-opus-5-5",
    "amazon_bedrock": "anthropic.claude-opus-5-5",
    "bedrock_runtime": "global.anthropic.claude-opus-5-5",
}
EFFORT = "medium"
BATCH_LONG_OUTPUT_BETA = "output-300k-2026-03-24"
```